**Q: Say I use some unprofessional language in a claude-tag-plugins discussion. Is the mildest response a private note from the community leaders?**

Yes. Correction is level 1 of the four enforcement levels in the anthropics/claude-tag-plugins Code of Conduct, and it covers inappropriate language or other behavior deemed unprofessional or unwelcome in the community. The consequence is a private, written warning from community leaders. That warning clarifies the nature of the violation and explains why the behavior was inappropriate. One part may not stay private, though: a public apology may be requested.